# Mods and the agents view in Claude Code 2.1.287

Claude Code 2.1.287, released on October 1, 2026, extended what plugins can do and changed how a user finds and talks to sessions.

**Claude Mods.** The release introduced Claude Mods, which allowed plugins to modify deeper Claude Code behavior. A built-in mod called "You should know" shipped in the same version. With it on, a side agent watches the session and flags things that the user or Claude might miss. The mod was offered for first-party sessions with telemetry on, and this command turns it on:

```
/plugin enable cc-plugin-you-should-know@builtin
```

**Finding a session.** The agents view, which lists sessions, gained a filter written as `n:<text>`. It matches the text against session names and tasks, so `n:billing` narrows the list to sessions whose name or task matches "billing". In 2.1.287, filters also began to show matches inside collapsed sections, and pressing Enter opened the first match. The Enter behavior was revised one day later: version 2.1.288 (October 2, 2026) made Enter open the session whose name matches best instead of the top row.

**Replying to a session.** Version 2.1.287 changed replies sent from `claude agents` so that they arrived as queued messages. Slash commands sent while a turn was running began to run when that turn ended. The one exception was `/stop`, which was left out of this deferral.

Running `claude --version` shows which version is installed, and therefore which of the two Enter behaviors applies.